An accounting-software team has a capable general-purpose agent, but it knows nothing about the firm's month-end close: the order of steps, the account naming, or the checks reviewers expect. The team wants to package that know-how once.

Skills in Claude Managed Agents fit this need. A skill is a reusable, filesystem-based resource that gives an agent domain-specific expertise in the form of workflows, context, and best practices. Skills are what turn a general-purpose agent into a specialist.

The team can create the close procedure as a custom skill through the Skills API and list it in the agent's `skills` array:

```json
{ "type": "custom", "skill_id": "skill_abc123", "version": "latest" }
```

No one has to tell the agent when to use it. The agent uses skills automatically when they are relevant to the task at hand, such as a request to reconcile the month's accounts.